Taking away someone's role on self-hosted Claude Managed Agents leaves the agent runs that they scheduled untouched: new sessions still start under their name, just as they do after a person leaves. The permanent fix is for an administrator to archive each scheduled deployment that the person created. A second set may need attention when the person held the server API key. List the deployments made with that key by giving `server` as the subject, and review them.